**Four misconceptions about Claude's legacy usage and cost endpoints**

The legacy Usage and Cost API, supported for Claude Console organizations, has a usage endpoint (`/v1/organizations/usage_report/messages`) and a cost endpoint (`/v1/organizations/cost_report`). These four beliefs about the pair are wrong.

**"The cost report is the usage report with prices attached."** Their coverage differs in both directions. Code execution is reported by the cost endpoint alone, and Priority Tier can be followed through the usage endpoint alone.

**"Summing the cost report captures Priority Tier spending."** It does not, since Priority Tier is billed under a different model and its costs are left out of that endpoint. Track the usage by filtering or grouping on `service_tier` and looking for the value `priority`:

```bash
curl "https://api.anthropic.com/v1/organizations/usage_report/messages?\
starting_at=2025-01-01T00:00:00Z&\
ending_at=2025-01-08T00:00:00Z&\
group_by[]=service_tier&\
bucket_width=1d" \
  -H "anthropic-version: 2026-10-21" \
  -H "x-api-key: $ANTHROPIC_ADMIN_KEY"
```

**"No code execution in the usage report means none ran."** The usage endpoint never includes code execution, so its absence there proves nothing. The charges sit in the cost endpoint, under `Code Execution Usage` in the description field, alongside the other cost types that endpoint tracks: token usage and web search.

**"Costs can be fetched by the hour."** Buckets of `1m` and `1h` belong to the usage endpoint, which also accepts `1d`. The service-level breakdowns from the cost endpoint are available at daily granularity (`1d`) and nothing finer.

Teams starting a new integration are directed to the Usage and Cost Analytics API (beta) instead of these endpoints.